The Claude Cookbook guide "Classification with Claude" (May 19, 2024) presents large language models (LLMs) as a strong option where traditional machine learning systems have faced challenges. It singles out two kinds of problems: classification governed by complex business rules, and classification with low-quality or limited training data. According to the guide, systems built on LLMs go beyond traditional approaches when data is scarce or business requirements are intricate. It demonstrates the argument in Python with `claude-haiku-5-5`, sorting insurance support tickets into 10 categories with only 68 labeled training examples.